**How to read text and tool calls from a response in the Anthropic Go SDK**

A response from `client.Messages.New` carries its output in `resp.Content`, a list of content blocks. Each element has the type `ContentBlockUnion`, a flattened struct that stands in for every kind of block. Call `block.AsAny()` to obtain the concrete variant, then use a type assertion or a type switch.

1. To print the model's text, assert the variant to `anthropic.TextBlock`:

```go
for _, block := range resp.Content {
    if text, ok := block.AsAny().(anthropic.TextBlock); ok {
        fmt.Println(text.Text)
    }
}
```

2. Once `resp.StopReason` is `anthropic.StopReasonToolUse`, look for `anthropic.ToolUseBlock`, the variant that represents a tool call.

3. Decode the call's arguments. `block.Input` is a `json.RawMessage` rather than a parsed value, so take the raw JSON from `variant.JSON.Input.Raw()` and unmarshal it into a struct with `json` tags.

4. Build the reply with `anthropic.NewToolResultBlock(toolUseID, content, isError)`. It returns a `tool_result` block typed as `ContentBlockParamUnion`. The first argument becomes the `tool_use_id`, and its value is the `block.ID` of the call being answered.

Steps 2 to 4 look like this for a tool that adds the integers `a` and `b`:

```go
toolResults := []anthropic.ContentBlockParamUnion{}
for _, block := range resp.Content {
    switch variant := block.AsAny().(type) {
    case anthropic.ToolUseBlock:
        var in struct {
            A int `json:"a"`
            B int `json:"b"`
        }
        if err := json.Unmarshal([]byte(variant.JSON.Input.Raw()), &in); err != nil {
            log.Fatal(err)
        }
        result := fmt.Sprintf("%d", in.A+in.B)
        toolResults = append(toolResults,
            anthropic.NewToolResultBlock(block.ID, result, false))
    }
}
```

The final `false` is the `isError` argument and marks this result as a success.